`current_ip` and `ip_range` are extra error fields that the IP allowlist endpoints of the Claude Admin API (beta) return with some failures. They sit in `error.details`, beside `error_code`, which carries the specific code. `current_ip` gives the caller's address when a write would lock the caller out, and `ip_range` names a duplicated or overly broad range. These errors follow the standard Claude API error format. A plain 400 without one of the specific codes means that the body, a range, a query parameter or the `anthropic-version` header is invalid. Its message names the field to correct.